**I blocked `*.frame.claudeusercontent.com` at our self-hosted Agent Proxy, but sessions still have the Artifact tool. What did I miss?**

The block and the tool are separate. `*.frame.claudeusercontent.com` is the Artifact host, one of the Anthropic hosts that Claude Code's self-hosted Agent Proxy (beta) allows by default, depending on your organization and the kind of session. Blocking it with a Claude Tag bundle or a request hook stops requests to that host and leaves the Artifact tool turned on.

To turn off the tool, set this environment variable on the runner:

```
CLAUDE_CODE_DISABLE_ARTIFACT=1
```